A freight insurer's claims tool keeps junior adjusters away from some agent operations, using block rules in a permissions service that the team wrote itself. The developer plans to upgrade the agent servers tonight and tidy up the rules next week.

That order is unsafe for self-hosted Claude Managed Agents 0.20.0 whenever your own authorization service, also called a policy engine, controls access in place of the built-in roles. Release 0.20.0 renames some of the actions that rules allow or deny, and it splits others into narrower actions. A deny rule written for an old name doesn't deny the new name, so the junior adjusters could gain access silently.

Reverse the plan. Update the authorization service first, starting by adding the new action names to its rules and grants, and upgrade the servers only afterward.